**Recipe: start from off or start from on when trimming `agent_toolset_20260401`**

In Claude Managed Agents (beta), an agent's `agent_toolset_20260401` entry combines a `default_config` with per-tool overrides in `configs`. A multiagent team, where a lead delegates to specialist agents, can use the entry in two directions. The Python values below go in the `tools` argument of `client.beta.agents.create(...)`.

**Start from off, for an agent that must only look.** A code reviewer stays read-only when the default is disabled and three tools are switched back on by name:

```python
tools=[{"type": "agent_toolset_20260401",
        "default_config": {"enabled": False, "permission_policy": {"type": "auto"}},
        "configs": [{"name": n, "enabled": True} for n in ("read", "glob", "grep")]}]
```

**Start from on, for an agent that changes things.** An engineering lead needs most of the toolset but no web access, so it names the two tools to remove:

```python
tools=[{"type": "agent_toolset_20260401",
        "default_config": {"permission_policy": {"type": "auto"}},
        "configs": [{"name": n, "enabled": False} for n in ("web_fetch", "web_search")]}]
```

A test writer takes the same `configs` list. Its entry differs in one place: `default_config` reads `{"enabled": True, "permission_policy": {"type": "auto"}}`, with the flag spelled out.

**Finish the second recipe in the prompt.** The test writer keeps the tools that write files and run commands, because adding tests and executing them is its job. The line between test code and everything else is therefore drawn in its `system` text: "Do not edit non-test code; if the code under test looks wrong, report that instead." The same prompt tells it what to send back, namely pass or fail, the relevant output, and the paths of the files it added. The reviewer needs no comparable ban on editing, since `read`, `glob` and `grep` are all it holds.